**What stands between a new developer and a first `voyage-4` call**

Calling `voyage-4`, one of Voyage AI's text embedding models, through the Atlas Embedding and Reranking API takes a credential that comes from MongoDB. A developer without a MongoDB Atlas account signs up for one first; an existing user logs in. From an Atlas project, the navigation bar entry to open is **AI Model APIs**. The button there reads **Create model API key**, and after the key has been named, **Create** finishes the job. The credential produced by those steps is called a model API key.